**New admin here. Cowork is on and we're leaving Chat and Cowork unified off. How do I finish a Cowork-only Claude Science setup?**

On a Team or Enterprise plan, once **Local tasks** and **Allow local MCP servers** are on (if they appear):

1. An Owner opens **Organization settings > Claude Science** and selects **Set up**. If asked where members will use it, pick **In Cowork only**, then **Continue**.
2. Afterward, verify that **Members' computers** is on. Custom roles also require **Local code execution**.
3. Members add **Claude Science** from **Plugins** or **Customize** in the sidebar, unless an Owner installed it.
4. Members start a Cowork task on their computer in the Claude desktop app, version 19.28495.1 or later.

Claude Science is in beta. HIPAA compliance, or a customer-managed key covering only some workspaces, rules this out.